After stopping a Claude Code Remote Control server, which serves local sessions to claude.ai/code and the Claude mobile app, you may want an earlier session back rather than a fresh one. On v2.1.200 or later there are two ways. If you know the session's ID, run:

```bash
claude remote-control --session-id <id>
```

To restore the session that the directory's previous server started with, use `claude remote-control -c`, short for `--continue`. Pick only one of the two flags, and leave off `--spawn`, `--capacity`, and `--create-session-in-dir`, since none of them can accompany either flag.